A tutoring app on Claude Sonnet 5.5 might want light token spending for greetings and heavier spending for a difficult proof, all without losing its cached prompt. Changing the top-level `output_config.effort` between Messages API requests can invalidate all or part of the prompt cache. The route that keeps the cache, on supported platforms, is a per-message `output_config`. It must run with adaptive thinking, the default mode, because the `between_tools` thinking type rejects a mid-conversation change of level with a 400 error.